**How to draft a document with the Smarter Drafter MCP**

The Smarter Drafter MCP connects Claude to a firm's document automation engine, so that client-ready and courtroom-ready documents can be drafted through natural conversation. The plugin's listing in the Claude marketplace describes a session that runs in the following order.

1. **Describe the document.** Write a prompt that says what you need.
2. **Let Claude find the automation.** Claude identifies the right automation from your Smarter Drafter account.
3. **Wait for the fields to load.** Claude retrieves the full field schema, meaning the complete set of fields for that automation.
4. **Answer the questions.** Claude asks only the questions required to complete it.
5. **Let the engine assemble the document.** Your answers flow directly into Smarter Drafter's assembly engine.
6. **Collect the result.** The finished document comes back in the same conversation as PDF, DOCX, or EML.

Your own actions in this sequence are the opening prompt and the answers to Claude's questions. Finding the automation, retrieving the schema and assembling the document are handled by Claude and Smarter Drafter.

The Smarter Drafter MCP provides six tools, with these exact names:

```
create_submission
get_fields_by_form
get_submission_generated_documents_url
search_forms
submit_submission
update_submission_answer
```